A product analyst once asked Claude Code to read a heavily designed marketing page, and what came back was mostly styling code with little of the page's wording. She wants to know whether trying again is worthwhile.

Claude Code retrieves pages with its `WebFetch` tool, and fetched content has a limited budget. On CSS-heavy pages, that budget could be exhausted before the actual text was reached, which matches what she saw.

Claude Code 2.1.105 improved this. `WebFetch` now strips the contents of `<style>` and `<script>` elements from fetched pages. With the stylesheets and scripts inside those tags removed, CSS-heavy pages no longer use up the content budget ahead of the real text. On version 2.1.105 she can ask for the same page again, and those two kinds of content are dropped from the fetch.